**How to set up Claude Cowork before asking for a board deck**

What Claude Cowork hands back depends mostly on what you let it read. Connecting one more source usually improves a deck more than rewriting the prompt again, so put your setup time into access: the channels where the quarter was discussed, the folder that holds the finance report, and the dashboards you want checked.

1. **Open Claude Desktop and grant access to your local files.** This step is required for the workflow.
2. **Connect at least one source.** Slack, Google Drive or email qualifies, and one of them is required. Slack and Google Drive are connected through connectors.
3. **Set up Claude in Chrome if your prompt asks for live dashboard checks.** With it, Claude opens the dashboards you named, such as Looker and Delighted, in new browser tabs and pulls the current numbers directly from them.
4. **Choose where Claude begins.** You can point it at a Slack channel, a Drive folder or an email thread as its starting point.
5. **Optionally, add last quarter's board deck to your local files.** Claude picks up the structure that the board has already seen and keeps the metrics comparable from one quarter to the next.

Suppose your prompt asks Claude to compare the finance report on Drive with the Looker dashboard and to fetch the latest NPS from Delighted. That request draws on the Google Drive connector for the report and on Claude in Chrome for both dashboards, so check that both are in place before you send it.